**Q: We use custom roles in our HIPAA organization. What permissions does a role need for Claude Science on members' own machines?**

Turn on **Local code execution** for each role that needs to run Claude Science code. If a role should also use **Add compute**, the command for connecting a machine, turn on **Claude Code** and **Computer access** for that role too.

Role permissions come on top of the organization settings, so an Owner still turns on **Members' computers** in **Organization settings > Claude Science**. Before giving Claude Code to members who lack it, have them copy needed work out of Cowork task folders: by default, tasks inactive for more than 30 days can then be permanently deleted. Protected health information must stay out of Claude Science.